**Claude API or a cloud platform?**

*Our team already runs everything on a cloud provider. Must we go straight to Anthropic to use Claude, and if not, do we bring our Anthropic key along?*

You have a choice. Claude is available through the first-party Claude API at `https://api.anthropic.com` and through cloud platforms on AWS, Google Cloud and Microsoft Azure. Decide based on your infrastructure, feature availability, compliance requirements and pricing preferences. Feature availability varies by platform, so check that the features you plan to use are offered on yours.

As for the key, on a cloud platform you authenticate with that platform's own credentials.